Once a summary exists, it can look safe to stop asking for compaction, but on a Claude API message thread that produces a 400 error. Suppose threshold compaction (beta header `compact-2026-01-12`) returned a `compaction` block and you place it in the create request for a new thread. The request still needs the setting that enabled compaction in the first place, as does any other request that contains such a block. That setting is the `compact_20260112` entry in the `edits` list of `context_management`, kept with `pause_after_compaction` set to `true`.